**Timeline: the Bun Zig-to-Rust port through its compile step**

Jarred Sumner, co-founder of Bun, used Claude Code to migrate Bun from Zig to Rust. This sequence follows the step numbers in Anthropic's July 16, 2026 article on large-scale code migrations.

**Step 1, foundations.** Sumner wrote the rulebook, the guide for translating the code, by chatting with Claude and settling a policy for each area of ambiguity. Eight purpose-built subagents reviewed for 8 categories of common failure modes that he picked on intuition. The language gap he had to account for was manual memory management. Zig compiles a caller that forgets `defer allocator.free(buf)`, leaving the leak to show up at runtime, whereas Rust moves ownership to the caller, drops memory automatically, and rejects use-after-move or a double free at compile time.

**Step 2, stress test.** A mini-migration served as a "shakedown cruise." One agent translated three files by the rulebook, a second translated three files "like a senior Rust engineer," and a third turned the diff into new translation rules. Two critical issues were caught before they could spread across all 1,448 files.

**Step 3, translation.** Because cargo takes minutes, Sumner banned the compiler from the translation loop entirely and left it for the following step.

**Step 4, compilation.** An orchestrator script invoked the compiler once across the whole workspace. "Fixer agents" went through the resulting error list in parallel under adversarial review, and then the build ran again, with the cycle repeating. Thousands of Rust module errors emerged after cyclic imports, which Zig's lazy compilation had tolerated, were fixed. Sumner responded by changing the loop, encoding logic that classified whether to delete a dependency, move it, or restructure the boundary.

Steps 4, 5 and 6 (compile, run and match behavior) share one loop architecture and call for progressively less human judgment.